A Go program that needs to see which role-based access control (RBAC) roles an organization has, or to look up one role by ID, uses `client.Organization.RBACRoles` in the Anthropic Go SDK. Browsing roles is a GET on /v1/organizations/rbac_roles, exposed as `List`, which yields a `*pagination.PageCursor[anthropic.RBACRole]`. Fetching a single role is a GET on /v1/organizations/rbac_roles/{rbac_role_id}, exposed as `Get`, which needs only the context and the ID and yields `*anthropic.RBACRole`.

```go
var query anthropic.OrganizationRBACRoleListParams
roles, err := client.Organization.RBACRoles.List(ctx, query)

role, err := client.Organization.RBACRoles.Get(ctx, rbacRoleID)
```